`default_config` is an optional field on the `agent_toolset_20260401` entry in Claude Managed Agents (beta). It can hold a permission policy for the toolset. If you omit it, the agent toolset is enabled with the default policy, `always_allow`, and calls run without a check. Amazon Bedrock differs, assigning `auto`, or `always_ask` where `auto` isn't available. The minimal entry in Python is:

```python
tools = [{"type": "agent_toolset_20260401"}]
```